**I'm taking my OAuth-protected MCP server off localhost. What should its server URL be, and does a trailing slash matter?**

Set it to the exact `https` URL that clients connect to. A protected Model Context Protocol (MCP) server uses that URL twice: as the `resource` value in its Protected Resource Metadata (PRM), the document that tells clients which authorization servers to use, and as the audience it expects in a token's `aud`.

The trailing slash can matter in TypeScript. `new URL()` adds a trailing slash to a URL that has no path, and the token's `aud` then has to include that slash. If your server's URL is only a scheme and host, make sure that the authorization server issues tokens whose audience ends in `/`.